A researcher notices that the same slow search tool gives up after three minutes in the Claude tab but runs to the end in Code. On another day she left a tool's form open through a phone call, and the call still completed. Her lab uses Claude Desktop on 3P, the third-party deployment, and nobody has configured any time limit.

This is how the app behaves while `mcpToolTimeoutSec` (since version 1.37937.0) is unset. MCP tool calls time out after 180 seconds in the Claude tab and have no timeout in Code. On the device, forms, approvals and transfers for servers in `managedMcpServers` do not count, up to an hour a call. Calls to user-added local servers also end after 30 minutes without progress.

Her administrator can set the key to 60–3,600 seconds; it then applies in Code too and counts forms, file approvals and transfers.